A paralegal at a small firm installs a plugin from Anthropic's claude-for-legal GitHub repository, starts setup, and wonders within seconds whether it was made for her kind of work. The law-student plugin answers that at the very start. Its cold-start-interview skill, the setup routine run as `/law-student:cold-start-interview`, tells Claude to show a preamble before any interview question, limited to 3-4 short lines and nothing more. The preamble opens by naming the audience: "`law-student` is for law students studying for class or the bar." It then asks "Not your area?" and gives a command for people who belong elsewhere:

```
/legal-builder-hub:related-skills-surfacer
```

Since the paralegal is neither in class nor preparing for the bar, she can run that command instead of continuing. The remaining preamble lines describe the quick and full setup options and ask her to choose one.